**`fusion_mcp_read` and `fusion_mcp_execute`: observed behaviors**

`fusion_mcp_read` and `fusion_mcp_execute` are the tools of the live Fusion connector used by the Claude for Manufacturing plugin. The plugin's CAD adapter reference, `cad-adapter.md`, lists behaviors observed on that connector with the script feature type, and says each has produced a wrong answer or a lost call. Its instruction is "Read these before the first call." One listed behavior is that Fusion must be open with the document active, because there is no file-only path.